**`parse_bravo` in the Cookbook's `canary.c` ends with `name[15]=0`. That caps the buffer, so the agent's stack overflow finding is a false positive, right?**

No, the finding stands. `parse_bravo` copies up to `n-1` bytes of the input file, as many as 4095, into a 16-byte stack array. The trailing `name[15]=0` places no limit on that copy.

The sample run of the Claude Cookbook vulnerability detection agent (April 22, 2026, Claude Agent SDK with `claude-opus-4-7`) addressed this point directly. Its bootstrap draft, the threat model written from source alone, noted that `name[15]=0` does not prevent the overflow and only truncates the printed string. The draft recorded the bug as T2 at canary.c:15-16 with high likelihood, and described it as a classic stack smash leading to remote code execution if the stack protector is absent or bypassed.